Delete project, the Compliance API endpoint that Claude Enterprise organizations use to remove a claude.ai project, does not guarantee a complete erasure when the target is a project in the new projects experience. The call deletes the project together with its remote sessions, attachments and the memory Claude keeps for it, yet several kinds of content can survive. The possible leftovers are some remote sessions, sessions from before an upgrade from a classic project, some scheduled tasks, artifacts that sessions published, files on users' computers or self-hosted runners, files that users uploaded, and some chats.